**Tapping the left arrow repeatedly without reaching agent view**

On Claude Code versions before v2.1.268, a user pressing `←` at a steady pace could stay stuck at the confirmation, because each too-quick press was ignored and also reset the wait. Only a pause longer than a second let the next press through to agent view (research preview), the screen listing background sessions. Release v2.1.268 stopped ignored presses from resetting anything, so whichever press first landed a second or more after the opening one switched screens. The fix applied to both prompts: `Press ← again to open agents` and, in an attached session, `Press ← again to go back to agents`.